A Zoom whiteboard URL of the form below contains two identifiers, and only one of them is right for the Zoom Whiteboard MCP (Model Context Protocol) server:

```text
.../wb/db/<whiteboard_id>/p/<number>
```

The number at the end, after `/p/`, identifies a page or subresource. The Zoom plugin's `zoom-mcp/whiteboard` skill in anthropics/knowledge-work-plugins says to pass over that number and take the segment directly after `/wb/db/`, because that segment is the `whiteboard_id`.